# Code Review: A Stop Button Built on the TypeScript Agent SDK

The handler below runs against Claude Code v2.1.205 or later, where `interrupt()` resolves with a receipt whose `still_queued` array lists UUIDs of pending user messages. `q` is the `Query`; `sent`, `resend` and `markIdle` belong to the application.

```typescript
const receipt = await q.interrupt();
const ids = receipt?.still_queued ?? [];
if (ids.length === 0) markIdle();
for (const id of ids) {
  if (!sent.has(id)) throw new Error(`Unknown message ${id}`);
  resend(id);
}
```

**Remove `resend(id)`.** Any listed message that isn't cancelled enters the conversation, response or no response, so this line gives Claude each message twice.

**An early interrupt doesn't justify resending either.** When the interrupt lands before the session's first turn starts, Claude Code aborts that turn as soon as it begins, and the listed messages in it get no response. They still count as delivered.

**Don't throw on an unknown ID.** The list can contain UUIDs this client never sent, for example triggers from session-scoped scheduled tasks. Ignore them.

**`markIdle()` assumes too much.** Only main-thread messages enqueued with a UUID are listed, and messages addressed to a subagent are out of scope. An empty array doesn't establish that nothing else will run.

**Keep reading the receipt.** That part is right. The receipt captures the state when the interrupt is processed and, on a clean interrupt, precedes the interrupted turn's `SDKResultMessage`. Inspecting the queue after that result would be too late, since the next queued turn starts immediately.

Revised, with `showPending` as an application helper:

```typescript
const receipt = await q.interrupt();
if (receipt) {
  showPending(receipt.still_queued.filter((id) => sent.has(id)));
}
```